# Where to Run Contract Reasoning: A Decision Guide

Contract Reasoning, a skill in Anthropic's experimental Claude for Healthcare plugin, parses a set of contracts and answers questions about them. Parsing is heavy work and its cache lives on disk, so the choice of machine matters.

**Is the environment a cloud session or a container?** The skill's README advises against remote environments such as Claude Cowork's cloud sessions and containerized runners. Their filesystems are wiped between sessions, which forces the entire corpus to be parsed again each time. Their small CPU allocations also stretch OCR of scanned documents from minutes into hours. A local machine parses the corpus once, caches it by content, and starts each later question instantly.

**Are the contracts stored somewhere else?** They need to be on the filesystem of the machine that runs the skill's server. The skill is currently single-user and local-only, and MCP connectors and other ways of reaching data are planned rather than available.

**Is the machine airgapped?** Text-layer extraction (`lit parse --no-ocr`, using the liteparse extractor) needs no network. OCR is different: its first run fetches the tesseract language file `eng.traineddata`, about 15 MB, and caches it, on macOS in `~/Library/Application Support/tesseract-rs/tessdata/`. An airgapped host must have that file staged in advance and `TESSDATA_PREFIX` set. Otherwise, extracting scans fails without an obvious cause.

**Should the data live somewhere other than the default?** The database and observations log are kept at `~/.claude/data/healthcare/documents/`. That location is global to the machine, so learned knowledge carries from one project to the next and survives plugin upgrades. Setting `$CLAUDE_HEALTHCARE_DATA` changes the parent directory, and the server adds `/documents` to it. No sandbox allowlisting is needed, since the server creates and writes the location itself.